**HTTP 400 for unsupported MCP versions**

Status 400 is the response that a remote MCP server should give to a request for a protocol version it does not support. The rule appears among the deployment checks in `remote-http-scaffold.md`, the reference on streamable-HTTP servers in the `build-mcp-server` skill, which ships in Anthropic's `mcp-server-dev` plugin. It belongs to the item asking that the server honor the `MCP-Protocol-Version` header.